**First review in minutes**

Minutes is the target for how long a pull request should wait for its first review once Claude is part of the review loop. That wait is one early signal of progress; another is the fraction of review comments that get resolved with no human touching the branch. The slower, outcome-level check sets the defects and vulnerabilities stopped before merge against the ones that reach production. These two leading indicators and one lagging indicator are how "The AI-native SDLC playbook", Anthropic's guide to the AI-native software development lifecycle, measures AI PR review.